**Changing an agent's direction mid-run in Claude Managed Agents**

When a running session is heading the wrong way and should stop, send `user.interrupt` and follow it with a `user.message` containing the new instructions. When the work can continue and you only want to add guidance, skip the interrupt and send the `user.message` alone, which the agent may notice at its next turn boundary. Claude Managed Agents, Anthropic's hosted agent harness, treats the first approach as interrupt and redirect and the second as steering.